**SSO works, seats are assigned, and training has run. Isn't our Claude Enterprise deployment finished?**

Not yet. Anthropic's administrator guide describes a Claude Enterprise deployment in four phases: Technical Setup, Change Management & Launch, Enablement & Training, and Scaling Adoption. You have reached the start of the fourth. Scaling Adoption follows the initial deployment and has three aims: expanding usage, building internal ownership, and demonstrating sustained value across the organization. In practice that means bringing more teams on, reporting business impact to leadership, introducing advanced features gradually, revisiting governance as usage grows, and naming a program owner.